Days are written one way going in and another way coming out of the Claude API's beta Claude Code Usage Report (`GET /v1/organizations/usage_report/claude_code`). A request names its UTC day without a time, as in `starting_at=2026-07-01`. A returned record carries a full RFC 3339 timestamp fixed at midnight UTC, for instance `"2025-08-08T00:00:00Z"`. A parser should therefore expect YYYY-MM-DD only in `starting_at` and a date-time value in each record's `date` field.